All that a library-catalog vendor's database kept about an agent run was the session ID. Now a Java job needs the identifier of the GitHub project attached to that run, and nobody saved it.

Claude Managed Agents can return it. Things attached to a session, such as a mounted repository, are called resources, and each has its own ID. The Java SDK lists them with `client.beta().sessions().resources().list(...)`, a beta-namespace call that takes the session ID. An entry that is a GitHub repository is read with `.asGitHubRepository()`, and `.id()` on the result gives the resource ID.

```java
var listed = client.beta().sessions().resources().list(session.id());
var repoResourceId = listed.data().get(0).asGitHubRepository().id();
```

Here `listed.data()` holds the entries, and `get(0)` takes the first one, which suits a session whose only resource is that repository. The resource ID is the value that `client.beta().sessions().resources().update(...)` expects when the repository's authorization token is replaced.